**MCP tunnel proxy shows no reload after renewal**

If `TLS certificate reloaded` is missing after you write your renewed certificate to a Claude Enterprise MCP tunnel install, the `mcp-proxy` log points to the cause. With no failure logged, and provided `mv` or `install` wasn't used on Docker Compose, the files never came into the proxy's view, so verify that they went to the right install. If instead the old certificate remains in service because the files need correcting, the log shows `reload cert failed` without a later reload.